**Stop hunting for a workaround**

A contractor maintaining a museum's ticketing app was asked to halt Claude activity recording. The setting wouldn't change, so he deleted the integration's key, then began sketching a script to force the change some other way.

The right step is to ask a person. An organization that can't turn off the Compliance API on its own should contact its Anthropic account team or Anthropic support at https://support.claude.com.

Normally an admin turns it off with the same **Compliance API** toggle used to enable it. One known case where that isn't possible is a Claude Console organization with Enterprise Frontier Safeguards, because Safety Cases and Access Transparency depend on the Compliance API.

Before sending the request, the museum should confirm that it accepts the cost: activity and transcripts not captured while the Compliance API is off can't be recovered later.